Five items have to come out of the financial model before the valuation in Anthropic's initiating-coverage skill can start: projected free cash flow for 5 years, revenue projections, EBITDA projections, terminal year metrics, and the balance sheet figures for debt, cash and shares. The model, built in Task 2 (Financial Modeling), must also exist, have a known location and have accessible projections. A failed check means stopping to finish Task 2 before going on. These checks form the Input Verification step of Task 3 (Valuation Analysis) in the equity-research plugin of anthropics/financial-services.